**What happens to an oversized image in the Claude API**

An image larger than a model's edge or token limit meets one of several outcomes, and the outcome decides how your code treats the pixel coordinates Claude returns.

The default outcome is a silent downscale. Claude shrinks the image to the largest aspect-preserving size that fits and reports positions in that smaller image. If you had no chance to shrink the file first, perhaps because another system you can't modify supplies it, the coordinates are still usable. Compute the size Claude resized the image to, then convert each returned point either to normalized values or to pixels on the original.

A second outcome is one you request. An image content block in a Messages request can ask to be rejected instead of resized:

```json
{
  "type": "image",
  "source": { "type": "base64", "media_type": "image/png", "data": "..." },
  "transformations": { "oversized_image": "error" }
}
```

The third outcome comes from the API's request limits, such as the hard cap of 8,000 px on the longest side. Automatic resizing works only inside those limits. Past them, the request fails with a validation error whatever the `transformations` setting is.

The fourth outcome belongs to the computer use and browser use toolsets, through which Claude works from screenshots that your application sends back. A screenshot or zoom image in a `tool_result` is never downscaled for you: if it exceeds the model's limits, the API answers with a validation error. Your application therefore has two jobs. It shrinks each such image to fit before returning it, and it scales the coordinates Claude replies with back up to the dimensions of the screen.